**I'm writing a ticket for our platform team. What must exist before we install the Claude Managed Agents sandbox chart?**

For the `cma-sandboxes` Helm chart (Managed Agents is in beta), split the ticket in two.

Cluster-wide:
- The Agent Sandbox controller, which on Google Kubernetes Engine (GKE) is the Agent Sandbox add-on
- Nodes that run gVisor
- A network plugin that enforces NetworkPolicy

In your own namespace:
- Restricted Pod Security Standard labels
- A Secret containing the environment ID and the environment key
- The TLS certificate for the dispatcher, the component that polls the work queue and starts session pods

All of this has to be in place before the install. GKE adds version requirements and a maintenance exclusion on top.